The Media Handshake Request is msg_type 3 in Zoom RTMS. A client sends it on the media WebSocket, the connection that carries audio, video and other meeting data, and includes `media_params` with it. Zoom's media server replies with a Media Handshake Response, which is msg_type 4. The Zoom plugin for Claude shows this exchange as the first step of the media message flow in its RTMS architecture reference in anthropics/knowledge-work-plugins.